Stripping sensitive information out of each request before it crossed the public internet, then putting it back into the model's response, was the complex workflow that one customer service AI company needed in order to use its first foundational AI provider. Anthropic's case study, which leaves that provider unnamed, describes this as a limitation that preceded the company's move to Claude. The company was ASAPP, which makes the GenerativeAgent product.